Among the uses of the Human Resources plugin for Claude is onboarding, the work of bringing a new hire into a role. The plugin's page in the Claude marketplace illustrates it with the prompt "Create a 30-60-90 day onboarding plan for a new product manager." Here the user specifies both the format, a 30-60-90 day plan, and the role of the person who is joining, a product manager.